**Design note: combining async tools with other Claude API features**

Async tools on the Messages API let Claude continue while a slow custom tool runs: the application first sends a `tool_result` with `status: "running"` and later sends the final result. A design that adopts them has to sort its other features into three groups.

**Unavailable together.** Batch processing doesn't offer async tools, and neither does compaction on demand. A workload that depends on either one needs ordinary tool results.

**Usable with limits.** Five features have restrictions when combined with async tools: the `thread` field, server tools, the MCP connector, programmatic tool calling and server-side fallback. Review the restrictions for each one that the design uses.

**Calls that can't take a running result.** Three of those limited features also produce calls that can never be async themselves: a call to a server tool, a call to an MCP connector tool, and a call issued by Claude's code through programmatic tool calling. A call to the wait tool, which Claude uses to pause until a result arrives, is excluded as well. Custom tool search adds a further case. Because its result holds `tool_reference` blocks, the application waits for the tool to finish and returns a single final result containing only those blocks.

Model choice is a separate constraint. The feature works on Claude Opus 4.8 and newer: `claude-opus-4-8`, `claude-opus-5`, `claude-opus-5-5`, `claude-opus-5-6`, `claude-sonnet-5`, `claude-sonnet-5-5`, `claude-sonnet-5-6`, `claude-haiku-5-5`, `claude-fable-5`, `claude-fable-5-1`, `claude-fable-5-2`, `claude-mythos-5`, `claude-mythos-5-1` and `claude-mythos-5-2`.